**`claude mcp list` and `claude mcp get` security fix**

These two Claude Code commands received a security fix in version 2.1.196:

```
claude mcp list
claude mcp get
```

They no longer spawn MCP servers defined in `.mcp.json` when the repository approved those servers itself through a committed `.claude/settings.json` file. In an untrusted workspace, the output shows `⏸ Pending approval` instead.